About 7,550 input tokens of definition overhead is what browser use reaches on Claude Sonnet 5 with every optional member turned on: roughly 6,670 for the defaults plus roughly 880 for the four optional ones. On the other supported models the same sum is about 7,490. Turning members off with `configs` lowers the total instead. To confirm a setup, get an estimate from the token counting endpoint beforehand and the exact figure from the response `usage`. The toolset being configured is `browser_toolset_20260801`.